**Q: If Claude needs a file that isn't on disk yet, does it insert into an empty path or what?**

There's a dedicated command for that. Claude's text editor tool, provided under the name `str_replace_based_edit_tool`, has `create`, which makes a new file with the content Claude specifies. The destination goes in `path` and the contents go in `file_text`. A call that adds a unit test file next to `primes.py` has this input:

```json
{
  "command": "create",
  "path": "test_primes.py",
  "file_text": "import unittest\nimport primes\n\nclass TestPrimes(unittest.TestCase):\n    def test_is_prime(self):\n        self.assertTrue(primes.is_prime(2))\n        self.assertTrue(primes.is_prime(3))\n        self.assertFalse(primes.is_prime(4))\n\nif __name__ == '__main__':\n    unittest.main()"
}
```

Because this is a client-side tool, your code writes `file_text` to that path in your own environment and sends back a `tool_result`.